# Briefing: starting a Zoom App from an older sample

**Situation.** A team bases its Zoom App on one of Zoom's official sample repositories. The Zoom plugin's zoom-apps-sdk migration guide, in anthropics/knowledge-work-plugins on GitHub, marks several of these as behind on the Zoom Apps SDK (`@zoom/appssdk`). It labels zoomapps-advancedsample-react (0.16.0), zoomapps-customlayout-js (^0.16.8) and zoomapps-texteditor-vuejs (^0.16.7) outdated, and zoomapps-serverless-vuejs (^0.16.21) slightly outdated. The React sample works, with an update recommended. The custom layout sample's Layers API may differ. The text editor's Y.js pattern and the serverless sample's Firebase pattern remain valid.

**How APIs age.** By the guide's account, Zoom typically retires an API in steps. The docs mark it deprecated, newer clients then return it in `unsupportedApis` (a list on the result of `config()`), and future client versions stop running it. The recommended defence is a `getSupportedJsApis()` check at startup together with fallbacks.

**A fallback in practice.** Authorization can switch from In-Client OAuth to web redirect OAuth when the client does not list `'authorize'`:

```javascript
const { supportedApis } = await zoomSdk.getSupportedJsApis();

if (supportedApis.includes('authorize')) {
  await zoomSdk.authorize({...});
} else {
  window.location.href = '/install';
}
```

**Bringing the SDK forward.** The guide's upgrade checklist begins with changing `@zoom/appssdk` in package.json, running `npm install` and checking the changelog for breaking changes. Testing follows: every capability in the Zoom client, the presence of the app's APIs in `getSupportedJsApis()`, both the meeting and main client contexts, and the browser preview fallback. Finally, the `version` parameter in `config()` is updated if needed.